No process inside a Claude Managed Agents (beta) container can see the Personal Access Token that unlocks its GitHub repo, and that includes programs the agent writes itself. The token is simply not there to be read or sent elsewhere. Pulls, pushes and GitHub REST calls against the attached repository still authenticate, because the credential is added after each request exits the sandbox. The component that adds it is an Anthropic-side git proxy, and the credential is the `authorization_token` of the `github_repository` resource.